**I supervise students at a law school clinic. There's no general counsel here, so how would the regulatory-legal plugin handle escalation for us?**

Pick "Government / legal aid / clinic" when the `/regulatory-legal:cold-start-interview` skill, from Anthropic's claude-for-legal repository, asks about your practice setting. For that option the skill asks about your supervision structure and any restrictions on your practice. It then substitutes the supervision chain used in that kind of setting, naming a supervising attorney, a director or an oversight committee as examples. The skill's instruction is to "Keep the structure, relabel the roles," so the escalation entries in your practice profile have the same shape as elsewhere but point to the people who actually supervise the work.